AWS SigV4 signing authenticates the curl request that creates a telemetry destination (an OpenTelemetry export endpoint) on Claude Platform on AWS, replacing the Anthropic API key. `--aws-sigv4` names the region and the service `aws-external-anthropic`, `--user` supplies the access key ID and secret access key joined by a colon, and the `x-amz-security-token` header carries the session token.

```bash
--aws-sigv4 "aws:amz:$AWS_REGION:aws-external-anthropic" \
--user "$AWS_ACCESS_KEY_ID:$AWS_SECRET_ACCESS_KEY" \
-H "x-amz-security-token: $AWS_SESSION_TOKEN"
```